**Quick experiment: I'd like to override one option on my self-hosted Claude Managed Agents Compose stack through an environment variable and leave the YAML untouched. Any risk?**

There is one, and it can cost you the server. In the Docker Compose stack, don't set a variable for a setting that belongs in the settings file unless the documentation tells you to. If the file depends on that setting, `docker compose up` can fail and leave the server down.

Make the change in `compose.config.yaml`, the stack's settings file, and apply it with `docker compose restart cma-server`. Then confirm that `docker compose ps cma-server` shows `healthy`. Environment variables are the route for credentials, which never go in the file, and for cases where the documentation calls for a variable.